`otlp_headers_change` is an optional field of `org_cowork_otlp_settings_updated`, the Claude Compliance API activity for updates to an organization's Cowork OpenTelemetry export settings. It tells whether the export headers were set or cleared, and its value is `"cleared"`, `"set"`, `"unspecified"` or null. Header values are never included. Any non-empty submission is recorded as `"set"`, including a resubmission of a value that did not change.